An engineered PD-1 reported to bind thousands of times more tightly than natural PD-1 beat it by only 0.01 in predicted interface confidence on PD-L1, 0.84 versus 0.83. The single marketed antibody that was recognised, avelumab, also landed at 0.83, while BMS-936559, which went no further than early-phase trials, came in at 0.64–0.68. Across all recognised binders the three-program mean ipSAE spanned 0.64–0.84 without following binding strength. Anthropic's Binder Gauntlet back-tests use these numbers to show that the screen reports how confident ESMFold2 and Protenix are, not affinity.